Observation is a FHIR R4 resource with two required fields, `status` and `code`, as listed in the resource examples reference of the `fhir-developer` skill in Anthropic's Claude for Healthcare plugin. The skill's vital-signs sample also sets `category` to the code `vital-signs`, points to the patient through a `subject` reference, and uses `effectiveDateTime` and `valueQuantity`:

```json
{
  "resourceType": "Observation",
  "status": "final",
  "category": [{"coding": [{"system": "http://terminology.hl7.org/CodeSystem/observation-category", "code": "vital-signs"}]}],
  "code": {"coding": [{"system": "http://loinc.org", "code": "8480-6", "display": "Systolic blood pressure"}]},
  "subject": {"reference": "Patient/123"},
  "effectiveDateTime": "2024-01-15T10:30:00Z",
  "valueQuantity": {"value": 120, "unit": "mmHg", "system": "http://unitsofmeasure.org", "code": "mm[Hg]"}
}
```